**Q: Exact paths for Claude Desktop's migration status file, per OS?**

The file is `history-import-status.json`, which Claude Desktop 4.16336.0 and later write for each user during the migration from a cloud provider to Claude Enterprise. It sits in the user's Claude data folder:

- macOS: `~/Library/Application Support/Claude/`
- Linux: `~/.config/Claude/`
- Windows: `%APPDATA%\Claude\`
- Windows with the MSIX installer from Anthropic: `%LOCALAPPDATA%\Packages\Claude_pzs8sxrjxfjjc\LocalCache\Roaming\Claude\`
- Windows with that MSIX installer, on computers where Claude moved its data out of the package: `%LOCALAPPDATA%\Claude-Data\claude_pzs8sxrjxfjjc\`

These are the folders that Claude Enterprise uses, so don't look in `Claude-3p`. A script running as SYSTEM or root has to read each user's own folder.